The use-case-triage skill in the ai-governance-legal plugin (anthropics/claude-for-legal) prescribes a set format for each triage of a proposed AI use case. A work-product header comes first, following `## Outputs` in the plugin config and differing by role. Next are the use case as Claude understands it, the classification (APPROVED, CONDITIONAL or NOT APPROVED), and the registry match, given as Direct match, Near match with the entry's name, or No match. Then come 1-3 sentences of reasoning and the red lines triggered, either None or a list.